**Our network team renewed a certificate authority and Claude Code now fails with `CERT_SIGNATURE_FAILURE`. Will the error tell me anything I can pass to IT?**

It will from version 2.1.326. That Claude Code release improved the `CERT_SIGNATURE_FAILURE` connection error so that it names a possible cause after a CA (certificate authority) renewal and says what IT can change.

Two other messages were reworked in the same release. When a team's pooled group budget is used up, the message now says when the budget resets. When the API refuses a Console sign-in, the error now says to run `/login`, where it previously pointed to an admin setting.